Retiring one Docker Compose host from a Claude Enterprise MCP tunnel means halting its tunnel client, removing its containers, and taking any daily renewal for that install off the host's schedule. From the deployment directory, the first two are done like this:

```bash
docker compose stop tunnel-client && docker compose down
```

The same directory may have produced further projects, which `docker compose ls -a` reveals. Each of those needs the stop command too, with its project named through `-p <name>` following both occurrences of `docker compose`.